**Would the eval notice an eight-point improvement?**

An eight-point gain might be enough for a team to adopt a rewritten prompt in its Claude-powered app. If the eval has 25 cases run twice, chance variation in the pass-rate is about ±14 points, so the gain would be buried. Discovering that after paying for several rounds of iteration is the costly route. Comparing the two figures while the input set is still being built, and sizing for detection along with reviewability, is the approach for any eval known in advance to be used for hill-climbing.